**Is cloudflared in a Claude Platform MCP tunnel some kind of Managed Agent that runs on my side?**

No, cloudflared is not related to a Managed Agent. It is Cloudflare's open-source tunnel connector, one of the two containers you run for an MCP tunnel (a research preview feature on Claude Platform).

Its role is transport. cloudflared initiates the outbound-only connections from your network to the tunnel edge, the Cloudflare edge servers that the tunnel runs over. It then carries encrypted traffic between the edge and the proxy, Anthropic's component that routes requests to your MCP servers. Incoming requests are handed to the proxy on `localhost:8080`. You may see cloudflared called "the outbound connector" or "the tunnel connector".